**Q: When I wipe a word or half a line from my Claude Code prompt with a shortcut, is there any way to know what vanished without seeing it?**

Yes. With screen reader mode turned on (one way is `claude --ax-screen-reader`), Claude Code announces the text that a word or line deletion removed. The announcement happens for these text editing shortcuts:

- Word deletion: `Ctrl+W` or `Alt+D`, plus `Option+Delete` on macOS and `Ctrl+Backspace` on Windows.
- Deletion back to the start of the line: `Ctrl+U` or `Cmd+Backspace`.
- Deletion forward to the end of the line: `Ctrl+K`.

After pressing `Ctrl+K`, for instance, you hear the text that was removed between the caret and the end of the line.